A hotel group has a Slack workspace per region, each with channels starting `ops-`. Claude was invited to several of them last year. Giulia, an Owner, wants to attach a bundle by name and needs to know exactly which channels it will reach.

A Claude Tag channel rule's reach depends on where she creates it. A rule for all workspaces, or one on the **Slack** page, covers matching channels in every connected workspace. A rule on one workspace covers only that workspace's matching channels.

Within that scope, an `ops-*` rule grants the bundle in every matching channel Claude is in, including the channels it was invited to before the rule existed. The exception is a channel whose name matches a blocked pattern. It stays off-limits even when the rule matches it, except in some Enterprise Grid setups.